**Signed in as a stranger after opening a link**

A person opens a callback link that someone passed along and ends up signed in to your product as somebody else. With Sign in with Claude (beta), this becomes possible when the back end lets the URL choose which pending sign-in to finish. The fix is to ask what this particular browser stored when its sign-in began. That random value lives in the browser's own session, and the callback must match it. The value is `state`, and it should never be used to locate the stored record.